Stopping a self-hosted Claude Managed Agents session (beta) from your operations tooling starts with finding the right work item ID. Look it up through List Work Items, sending the environment key in the header `Authorization: Bearer $ANTHROPIC_ENVIRONMENT_KEY`; an organization API key is refused by that endpoint. Because the tooling runs away from the worker host, nothing fills in the ID for you, so a script that reads it from the environment needs you to set `ANTHROPIC_WORK_ID`.